An interior-design studio tidies up by removing old Claude project files with a script. One removal is refused, so the developer makes a fresh credential with delete permission. The refusal comes back unchanged.

A 403 from the Claude Platform Compliance API normally means that the key lacks a scope, the permission an endpoint accepts. In that case the message starts with `Missing required scopes.` and, for a delete endpoint, names the requirement after `Needed:`. Project and file deletes have a second possibility on a project in the new projects experience: organization settings can refuse the delete. That 403 is not about scope, so a new key is the wrong remedy.

Such a response usually carries an error code, and the Compliance API places error codes in `error.details.error_code`. The script should check that field first and fall back to the message when no code is present.